**Clever workaround, I hope: Claude Sonnet 5.6 errors when I disable thinking, so I deleted the `thinking` field. No more 400. Thinking's off now, as it was on Claude Sonnet 4.5?**

The error is gone, but thinking is on. When a request omits `thinking` (`Thinking` in C# and Go), Claude Sonnet 5.6 runs it with thinking and returns no error to tell you so.

Your expectation comes from older behavior. The identical request runs without thinking on Claude Sonnet 4.6, Claude Sonnet 4.5, Claude Sonnet 4 and Claude Haiku 4.5. A clean response from Claude Sonnet 5.6 therefore doesn't show that behavior stayed the same.

Since thinking can't be turned off there, start at `low` effort, raise `max_tokens` because thinking uses output tokens, and make your code handle thinking blocks in responses.